To let Claude read SaaS (software as a service) analytics such as metrics, customers, subscriptions, plans, charges, and events, the Claude marketplace lists a plugin for that purpose. Its access is limited to reading, so it retrieves analytics data without modifying it. The plugin is called Baremetrics, and the analytics it reaches are those held in Baremetrics.